**Why trust API citations more than my "cite your sources" prompt?**

*I've maintained a prompt for ages that makes Claude tag its sources. Isn't the citations feature the same trick under another name?*

The mechanism is different, and so is the reliability. When citations are enabled on documents in a Claude API request, the API parses the citations into structured response formats. It also extracts `cited_text`, the quoted passage, directly. Because of those two steps, citations are guaranteed to contain valid pointers to the documents you provided.

That makes the feature more reliable than prompting Claude to cite sources. You enable it by setting `citations.enabled=true` on each document block, and all active Claude models support it.